**When I start a session in Claude Managed Agents, how do I control whether it picks up my newest agent config or an older one?**

The form of the `agent` field on `POST /v1/sessions` decides it. An agent in Managed Agents (beta) is a versioned config, and the field accepts two shapes.

A string ID is the shorthand, and it uses the agent's latest version:

```
agent: "agent_abc123"
```

An object pins an explicit version:

```
agent: {type: "agent", id, version}
```

Here `id` and `version` are the agent's ID and the version you want, such as the `agent.id` and `agent.version` you stored after `POST /v1/agents`. Use the string when each new session should follow the most recent update, and use the object when a session must run against one specific version.